**Staging test plan for a Claude Platform release, late December 2026**

*System under test:* an application that runs Claude Managed Agents sessions, hosts an MCP server, calls the OpenAI-compatible endpoint, and manages resources with Anthropic's Terraform provider.

**Test 1: Terraform plan is read line by line.** The provider release reported on December 15, 2026 made some arguments and attributes objects. Search the configuration for places that set them as strings, which stops `terraform plan`, and for places that compare them with strings, which produces no error. *Pass:* the plan proposes no unexpected change, destruction, or creation. A plan that merely completes is not a pass, because the string comparison fails silently.

**Test 2: sandbox calls are inventoried.** From December 15, 2026, the Claude API began to reject more calls coming from Managed Agents cloud sandboxes with `limited` network access, such as calls with another organization's API key or token. *Pass:* no such call remains in the code. A successful run is weak evidence, since the errors reached sandboxes in stages.

**Test 3: MCP traces join up.** API tracing exports OpenTelemetry spans to a destination. As of December 15, 2026, it created an MCP client span for every request and notification sent to an MCP server (`initialize`, `tools/list`, and `tools/call` are examples), both in Managed Agents sessions and on the Messages API. *Pass:* the `traceparent` logged by the server references that span.

**Test 4: exported content matches the destination setting.** Tracing reached `POST /v1/chat/completions` on December 15, 2026. *Pass:* if the destination is set to Full content, the prompts and responses of these requests appear there.